**Update Google-Managed Project Data Controls**

Update Google-Managed Project Data Controls is a POST endpoint in the beta Organization API of the Claude API. Its path identifies a Google Cloud project by number:

```
POST /v1/organizations/providers/google/projects/{project_number}/data_controls
```

A request can switch a data control on, switch it off, or change the key or bucket set for a region. These keys and buckets are the project's encryption keys and storage buckets for Claude on Google Cloud's Agent Platform. Any control or region that the request omits stays as it is.